A surveyor at a mapmaking firm reports a bug in a coordinate-conversion plugin for Claude. To reproduce it, a developer checks out the commit hash shown on the plugin's Git-backed collection and cannot find the faulty line there.

That hash is `last_sync_read_sha`, a field on the marketplace object in the Plugins API for Claude Enterprise organizations:

```json
{ "last_sync_read_sha": "9fceb02d0ae598e95dc970b74767f19372d61af8" }
```

It is the commit the last synchronization read from the repository. It is not necessarily the commit the served versions came from, so it can differ from what the surveyor is using. For a marketplace that is not synchronized, it is `null`.

To see the files members are served, the developer reads the plugin's `served_version_id` and downloads that version's `.zip` from `GET /v1/organizations/plugins/{plugin_id}/versions/{version}/content`. Both reads use an Enterprise Admin API key with `read:plugins`.